The office manager of a small cleaning company pays for HubSpot's Starter tier and wonders how finished posts would get scheduled. The worked example for the social-content-engine skill, part of Anthropic's small-business plugin, covers this setup. Its sample business, the HVAC company Okonkwo Mechanical, has HubSpot on Starter, where the example says social staging is not available. The skill therefore uses the CSV path instead.

On that path, Claude tells the owner that the HubSpot plan doesn't include social scheduling and hands over a file, `content-calendar-july.csv`, with the same dates, captions and images. The owner can import it into Buffer or Later. Claude adds a warning: "Nothing publishes until you import it and hit schedule". The email in that run isn't queued anywhere either; the owner pastes it into an email tool when ready.